MITRE ATT&CK provides a standard vocabulary of attacker techniques that most detection tools already use. Anthropic's post "Preparing your security program for AI-accelerated offense" recommends mapping detection coverage against it and prioritizing coverage for lateral movement and credential access. Anthropic's reasoning is that knowing which techniques a team can detect, and which it can't, is more useful than a general goal to "improve detection."